Strict tool use is the option to reach for on Claude Platform when tool inputs must match a schema. A tool input is the data Claude supplies when it calls one of the developer's tools, and strict tool use enforces that this data complies with JSON Schema. It sits alongside other parts of tool use, such as defining tools, handling tool calls and making parallel tool calls, and its specific concern is the conformance of Claude's inputs.